Dot or brackets? For a range filter in the Claude Platform Compliance API, the usual answer is a dot: `created_at.gte` is accepted where the endpoint defines it, and `created_at[gte]` is rejected with a 400. Empty brackets serve a different purpose, closing the name of an array filter such as `activity_types[]`. One API does place the range operator inside brackets, in the form `updated_at[gte]`, and that is the Safety Cases API.